**We cache right after a huge tool output on Claude Haiku 4.5, yet the user's next question still misses there. Bug?**

That's expected when a thinking block precedes the tool output. A thinking block can't have `cache_control`; it's cached as part of the content before a later breakpoint:

```text
Assistant: [thinking 1] [tool_use]
User:      [tool_result, cache breakpoint]
```

Here `thinking 1` belongs to the content cached at the `tool_result`. Claude Haiku 4.5 by default strips earlier thinking once a user message that isn't a tool result arrives. The user's question removes `thinking 1`, so the prompt cache for messages misses from that spot, ahead of your breakpoint. The breakpoint stays where you put it but can't prevent the miss. Cached tools and the system prompt are kept.